FastMCP, the Python MCP framework, builds each tool's JSON schema from the function's type hints and turns the docstring into the tool description. Because those docstrings land in Claude's context window verbatim, the `build-mcp-server` skill advises keeping them terse and action-oriented. In this example, `query: str` and `limit: int = 10` define the schema, and the one-line docstring is the description:

```python
@mcp.tool(annotations={"readOnlyHint": True})
def search_items(query: str, limit: int = 10) -> list[dict]:
    """Search items by keyword. Returns up to `limit` matches ranked by relevance."""
    return upstream_api.search(query, limit)
```